**Which backend and credentials a Code session uses**

Code sessions and tasks in Claude Desktop on 3P (third-party) share one provider and one endpoint. Credentials are shared as well, unless the session is started by the organization's launcher or runs over SSH with an AWS or Google sign-in on the host. The configuration behind this is `inferenceProvider` together with all the provider credential keys: `inferenceBedrock*`, `inferenceVertex*`, `inferenceFoundry*`, `inferenceGateway*`, `inferenceAnthropicApiKey`, `inferenceAnthropicAws*`, `inferenceAnthropicGoogleCloud*` and `inferenceCredentialHelper*`. The app passes them directly to the Claude Code process.